**I'm curious why a product marketer at Miro who was already automating things needed Claude Cowork. What was missing before?**

Kate Hostetler, Senior Product Marketing Manager at Miro, described two problems. The first was scattered context: what she needed for a project sat across Slack threads, meeting notes, emails, docs and Miro boards, and she spent more time gathering, reconciling and distributing information than thinking. The second was sharing. She said Claude Code's learning curve is steeper and the terminal is intimidating, so what she initially automated mostly stayed locked to her, and she couldn't easily hand things off or bring her team along. Hostetler said Claude Cowork closed that gap because it is collaborative and far more approachable.